A front-end developer previews her storefront from the Code tab of Claude Desktop. The dev server needs a payment API key, and she doesn't want it in `launch.json`, which is committed to the repository. She added the key to her saved environment, the selector entry that records where Claude runs, yet the server still starts without it.

Dev servers in Claude Desktop don't receive variables from a saved environment or from `~/.claude/settings.json`. A secret for a dev server belongs in one of these places:

* On macOS and Linux, export it in your shell profile.
* On Windows, add it to your user or system environment variables.
* On any platform, save it in the local environment editor, if you can open it.

She is on macOS, so she adds a line to her shell profile:

```bash
export PAYMENT_API_KEY=your-key-here
```

Whichever place you choose, restart Desktop afterward.